Moderators of a multiplayer game server rely on a Python bot, built on Claude Sonnet 5.6, that mutes players through a tool. The developer enabled an option to start tools sooner. Logs later show a mute applied during a reply that ended in `schema_enforcement_failed`, the stop reason Claude Sonnet 5.6 and Claude Opus 5.6 give when output never matches the schema.

The option is `run_tools_eagerly` in the Claude SDK, also spelled `runToolsEagerly`. With it, a complete tool call can run before the stop, so the tool may execute while the response's `stop_reason` is still unknown.

That timing conflicts with the safe rule for the Claude API: run tools only when `stop_reason` is `tool_use`, and on a stream only after `message_stop`. Tool calls in a failed response must not run. Because a mute should wait for that check, the developer stops using eager execution for this bot.